**Does a beta feature fall outside our normal Anthropic agreement?**

*I'm filling in an internal form before we try Resumable Messages on the Claude API, and it asks which terms apply. I had assumed that betas weren't covered by anything yet.*

They are covered, and your form should name two things. Resumable Messages is a beta feature, and it's provided under your agreement with Anthropic, such as the [Commercial Terms of Service](https://www.anthropic.com/legal/commercial-terms), and under the Beta Services section of the [Service Specific Terms](https://www.anthropic.com/legal/service-specific-terms).

The Commercial Terms of Service are one example of such an agreement, so cite whichever agreement your organization has with Anthropic, then add the Beta Services section alongside it.